**Design note: a text-message assistant that speaks only through tools**

*Context.* This assistant, modeled on the Claude Cookbook's SMS example, runs on the Claude API with the Python SDK. It reaches users only by SMS, so it should never answer with an ordinary, non-tool response.

*Tools.* Claude receives two. `send_text_to_user` sends a text message to the user, and `get_customer_info` looks up customer data by username. On each turn Claude should either send a text or fetch more information about the customer.

*Decision.* Set `tool_choice` to `{"type": "any"}`. This requires Claude to call one of the supplied tools and leaves the selection to Claude. The `auto` type was ruled out because it permits a reply with no tool call. Type `tool` was ruled out because it names one fixed tool, and the right tool varies from turn to turn.

```python
from anthropic import Anthropic

client = Anthropic()

tools = [
    {
        "name": "send_text_to_user",
        "description": "Sends a text message to a user",
        "input_schema": {
            "type": "object",
            "properties": {"text": {"type": "string"}},
            "required": ["text"],
        },
    },
    {
        "name": "get_customer_info",
        "description": "gets information on a customer based on the customer's username.",
        "input_schema": {
            "type": "object",
            "properties": {"username": {"type": "string"}},
            "required": ["username"],
        },
    },
]

def sms_chatbot(user_message):
    return client.messages.create(
        system="All your communication with a user is done via text message.",
        model="claude-haiku-5-5",
        max_tokens=4096,
        tools=tools,
        tool_choice={"type": "any"},
        messages=[{"role": "user", "content": user_message}],
    )
```

*Model constraint.* `any` is a forced mode. Claude Haiku 5.5 accepts it; Claude Opus 5.5, Claude Sonnet 5.5 and Claude Fable 5.1 return a 400 error, so moving to one of those models means changing this setting.